**Wasn't Vulcan Technologies the YC startup that used Claude Code for account management?**

No, that was Ambral. Vulcan Technologies, from Y Combinator's S25 batch, works on a different problem. Anthropic's November 2025 article "How three YC startups built their companies with Claude Code" reported that Vulcan Technologies was using Claude Code, Anthropic's agentic coding tool, to tackle regulatory complexity for the government and industry. Ambral, from the W25 batch, appeared in the same article as the company scaling AI-powered account management, and HumanLayer from F24 was the third startup profiled.